**Keeping a list of registered integrations current**

Noor, a platform engineer, keeps a wiki table of the services set up under her company's Anthropic organization. People forget to update it, so it holds retired entries and misses new ones.

She can drive the table from the Compliance API. `GET /v1/compliance/activities` returns `service_created` when an org service is explicitly created and `service_deleted` when an org service is deleted. Both carry a `service_name` string with the org service name, for example 'external:my-service'.

```
GET /v1/compliance/activities?activity_types[]=service_created&activity_types[]=service_deleted
```

Noor adds a row for each creation and removes it on the matching deletion, pairing them by `service_name`. The word "explicitly" matters here. A service can also be created implicitly in the request that creates a service key, which `service_key_created` reports through its `is_service_created` boolean.